Prompt cache reads on Claude Platform are priced as a share of a model's base input price, and the share depends on the model:

* **2.5%:** Claude Fable 5.2, Claude Mythos 5.2, Claude Fable 5.1 and Claude Mythos 5.1.
* **5%:** Claude Opus 5.6, Claude Opus 5.5, Claude Sonnet 5.6 and Claude Sonnet 5.5.
* **10%:** other models.

On Claude Fable 5.1, for instance, 2.5% of the $10 per million input tokens gives a read price of $0.25 per million.